The EU Cyber Resilience Act is one example of software supply chain regulation, which increasingly expects SBOMs (software bills of materials), update processes and vulnerability handling. These are the same practices that are recommended to administrators who manage local Model Context Protocol (MCP) servers across an organization. The effort spent on governing those servers therefore often does double duty, serving both fleet security and the organization's regulatory context.